**How workspace folder changes appear in the Compliance API**

The Compliance API lists an organization's activity at `GET /v1/compliance/activities`. When a Claude Desktop or computer use organization setting changes, the feed holds a `ClaudeOrganizationSettingsUpdated` activity, and the change is an entry in its `updates` array. Every such entry has a `type`, a `current_value` from immediately after the change, and a `previous_value` from immediately before it.

Three update types describe workspace folders, from broadest to narrowest.

The outer layer is `claude_desktop_workspace_folders_disabled`. It tracks the "Allow workspace folders" setting, which decides whether members may open folders on their computer in the Claude Desktop app. Because the type records the disabled state, true means the setting is off, while false or null means it is on.

The middle layer is `claude_desktop_workspace_folders_limited`, the choice offered under that setting. True stands for "Allow only the folders on the list", and false or null stands for "Allow all folders". While "Allow workspace folders" is off, neither option applies.

The inner layer is `claude_desktop_allowed_folders_changed`, written when the folder lists for "Allow only the folders on the list" change. Its `current_value` is always set and describes two lists, one for Mac and Linux and one for Windows:

```json
{
  "mac_and_linux_all_folders": false,
  "mac_and_linux_folder_count": 4,
  "windows_all_folders": true,
  "windows_folder_count": null
}
```

Here the Mac and Linux list applies and holds four folders. For Windows, "All folders" is chosen, so that list limits nothing. Both `_all_folders` fields are always set, and a count is null or absent exactly when its matching `_all_folders` field is true. A count of 0 means "No folders" is chosen. Counts can be the same before and after an edit, as when one folder replaces another or a folder is made read-only.